**Redirect URI and port for Claude Desktop bootstrap sign-in: is it the same for Entra and Okta?**

No, they differ. This applies when a Claude Desktop bootstrap server (the HTTPS endpoint that returns each user's configuration) uses a separate identity provider with PKCE.

- **Microsoft Entra ID:** register `http://127.0.0.1/callback` under **Mobile and desktop applications**. Leave the Redirect port field empty, since any local port is allowed.
- **Okta:** use a **Native** application and register a URI with a fixed port, such as `http://127.0.0.1:53180/callback`. Any fixed port works, and the Redirect port field must be set to the port you registered.
- **Other OIDC providers:** register `http://127.0.0.1/callback`, and fill in a port only if the provider enforces an exact-port match.

The Redirect port field sits under the Bootstrap OIDC parameters on the **Bootstrap config URL** card.